**Once SSO is on, I figured everyone in our Entra tenant can sign in to Claude automatically. Is that how it works?**

No, access is limited to the people you assign. Open the Claude application in Microsoft Entra ID, go to **Users and groups**, and assign the individuals or groups who should have access to Claude. Only those assigned people and groups are provisioned and allowed to sign in through single sign-on (SSO). Someone who exists in your tenant but hasn't been assigned, directly or through a group, won't get in via SSO. This step applies to Team plans, Enterprise plans, and Console organizations alike.